`deleted_at` is a chat metadata field in the Compliance API for Claude Enterprise organizations, populated when a user deletes the chat in claude.ai. That deletion removes the message content, attached files, tool-generated files, and artifacts (structured documents Claude generates inside a chat), with some documented exceptions. The chat still appears in the list with an empty `name`, and its messages are returned without their content. An export should handle such a chat as deleted rather than updated, because no content is left to fetch.